To tell a server which protocol version a request uses, a client on Model Context Protocol (MCP) revision `2026-07-28` writes the version into the request itself, every time. The place for it is the request's `_meta` field. Over HTTP the value appears in a second location as well, a header named `MCP-Protocol-Version`, which accompanies the `_meta` declaration and does not replace it.